An associate dean sees the waitlist for the school's free legal services growing and asks what an AI tool would be meant to change. The cold-start-interview skill in the legal-clinic plugin of Anthropic's claude-for-legal repository gives its own account. It describes law school clinics as "structurally capacity-constrained": a supervising professor manages 5–10 students, each carrying a handful of cases while juggling classes, and the whole workforce turns over every semester. The waitlist grows and people give up waiting.

The skill states that the plugin's job is to cut the time cost of everything around the lawyering, namely intake write-up, first drafts, research starting points and status updates. The stated aim is that the same students and professor serve more clients, and that students spend more time on analysis and strategy.